Over a year, an internal IT helpdesk agent has collected dozens of tools for accounts, laptops, tickets and printers. Each Claude API request carries all of their schemas, and the developer has started trimming descriptions by hand to slow the bill.

For many or heavy tool schemas, the matching lever is tool search with `defer_loading`. Tool search adds a step in which Claude looks for the tools it needs, and `defer_loading` is the setting used with it to put off loading schemas.

Size decides whether it pays. Under roughly 10K schema tokens, the search step is overhead and the lever should be skipped. So the helpdesk developer should total the schema tokens first. An agent with a few small tools, well below that mark, is better left alone.